**`limit` and `order` in the Claude for Government Compliance API**

`limit` sets the maximum number of events per page in the Claude for Government Compliance API. It accepts 1 to 5000 and defaults to 100. `order` sets the sort direction: `desc`, the default, returns events newest first, and `asc` returns them oldest first. Send the same `order` value with every page, because the cursor `after_id` continues in that order and the cursor `before_id` goes back the other way.